The `daily-production-report` skill of Anthropic's Claude for Manufacturing plugin normally lists week-over-week movers in the morning report, drawn from history: the day records written by `morning-plant-pulse`, or the plant's exports. If there is no earlier day in either the history or the exports, the skill has Claude skip the week-over-week comparison, and that table is omitted entirely.